**Q: Surely most people double-check what Claude tells them? What do users actually skip?**

Within the conversations Anthropic studied, fact-checking was the rarest behavior. The AI Fluency Index (February 2026) tracked 11 behaviors across 9,830 Claude.ai conversations, and checking facts and claims that matter appeared in only 8.7% of them.

The other four at the bottom of the ranking were consulting AI on approach before execution (10.1%), questioning AI reasoning that doesn't hold up (15.8%), defining the audience for the output (17.6%) and identifying when AI might be missing context (20.3%). These figures count only what was visible in the conversation with Claude itself.